**We've been building a Zoom meeting feature into our iOS app for a while now, and someone on the team asked how much we ought to save in case the app goes to the background. Any guidance?**

The Zoom plugin for Claude says to save the minimum that recovery requires. Its iOS Join/Start Pattern example for the Meeting SDK, in the `anthropics/knowledge-work-plugins` GitHub repository under `partner-built/zoom-plugin`, states the guardrail as "Persist minimal state needed for background recovery."

So the app should persist some state, limited to what background recovery needs. This is one of three guardrails for the attendee join and host start flows. The other two are keeping the SDK secret out of the iOS app bundle and registering delegates before initiating meeting transitions.